To shrink log records, an observability engineer named Hana capped the number of fields each one may carry. Soon after, her query joining Claude Code tool permission records to API responses returned nothing.

The cap is the OpenTelemetry SDK's `OTEL_LOGRECORD_ATTRIBUTE_COUNT_LIMIT`. When it falls below the number of attributes on a Claude Code `tool_decision` event, the SDK discards the ones Claude Code set last. These go before any other attribute, in this order, skipping any the event doesn't carry:

1. `parent_agent_id`
2. `agent_id`
3. `request_id`
4. `permission_mode`
5. `classifier_category`
6. `classifier_verdict`

Hana's join depends on `request_id`, third in line, so she needs a limit high enough for the whole event. The last three attributes drop in this order on Claude Code v2.1.302 or later, and the first three require v2.1.310 or later.